Farida runs finance for a logistics company on Claude Enterprise with usage-based billing. She wants one ceiling on the monthly Claude bill, whatever individual teams do, and some warning before anyone hits it. At the moment she checks the numbers by hand every Friday.

The organization spend limit in Claude Enterprise is the control she needs. It caps what the whole organization can spend, and alerts go out at 75% and again at 90% of that amount. An Owner or Primary Owner can change it.

She should treat it as a hard stop for all members. Once the cap is reached, usage halts for everyone until an admin raises the limit or the next billing period starts. Usage can also run slightly over a spend limit before it pauses, so the final figure may land a little above the number she chose.